**How to run a brainstorm in Claude Whiteboards**

Claude Whiteboards is a shared board, in beta since November 10, 2026, where a team brainstorms with Claude in real time. It works on web, desktop, and mobile. These steps follow a session from first idea to handoff.

1. **Check that it is switched on.** Whiteboards is on by default on Team plans and off by default on Enterprise plans. An admin can change this anytime in Organization settings > Artifacts.
2. **Talk the plan through.** You can describe a messy plan out loud, and Claude can turn it into a board that has a timeline with owners and dates.
3. **Bring in your team.** Colleagues collaborate on the board in real time. In a retro meeting, for example, everyone adds their notes, and Claude can sort them into themes and draft the action items for each person.
4. **Focus on one area.** Drag a box around any part of the board and ask Claude questions about it.
5. **Decide where the result goes.** Once the brainstorming is finished, Claude can convert the board into a doc or a deck. It can also bring the board into tools like Lucid, Miro, or Vani by Zoho, where you and your team continue working on it.

The same web, desktop, and mobile support applies to Claude Sheets and Claude Data, the two products Anthropic announced alongside Whiteboards. Claude Data has one additional requirement, which is a data connector such as a warehouse or CRM.